**Passing a setup token through `API_TOKEN` on Docker Compose**

`API_TOKEN` is the environment variable that carries a setup token into the setup component of a Claude Enterprise MCP tunnel on Docker Compose. Run this from the deployment directory on the first host, and paste the token at the prompt:

```bash
(
  printf 'Setup token: '; read -rs API_TOKEN; echo
  export API_TOKEN
  docker compose run --rm -T -e API_TOKEN setup </dev/null
)
```

On success, the log ends with `init completed successfully`.